**PR review: dropping the date suffix as a retirement workaround**

*A teammate's pull request changes `claude-opus-4-5-20251101` to `claude-opus-4-5` and `claude-sonnet-4-5-20250929` to `claude-sonnet-4-5`, titled "avoid deprecation." Approve?*

Reject it. Each short string is the same model's ID without a date, so both retirement notices covered it. The September 30, 2026 notice for `claude-sonnet-4-5-20250929` included `claude-sonnet-4-5`, and Claude Sonnet 4.5 was retired on Anthropic-operated platforms on November 30, 2026. The November 23, 2026 notice for `claude-opus-4-5-20251101` included `claude-opus-4-5`, and it set January 22, 2027 as the Claude API retirement date. Requests to a retired model fail under either ID. Ask for a change to the recommended replacements:

```text
claude-sonnet-4-5  ->  claude-sonnet-5-6
claude-opus-4-5    ->  claude-opus-5-6 (or claude-opus-5-5)
```

Claude Opus 5.5 is for organizations that can't meet Claude Opus 5.6's data retention requirement.